Working on a restaurant-review analyzer, a developer has two identifiers for the same workspace in her notes. She needs to spell out that workspace's full AWS resource name in a key's access rules and doesn't know which one goes at the end.

On Claude Platform on AWS, a full workspace ARN, as used in a key policy for customer-managed encryption keys (CMEK), has this form:

```text
arn:aws:aws-external-anthropic:<REGION>:<AWS_ACCOUNT_ID>:workspace/<WORKSPACE_ID>
```

`<WORKSPACE_ID>` is the workspace ID, which she can recognize because it starts with `wrkspc_`. It is not the compartment ID. The compartment ID has a different place in the policy, the `StringEquals` entry on `kms:EncryptionContext:anthropic:compartment_uuid`. `<AWS_ACCOUNT_ID>` is the ID of the AWS account that hosts her organization.